**The file-edit check in Claude Code worktree isolation**

The file-edit check is one of the rules Claude Code applies while a session is isolated in a git worktree, meaning a separate working directory with its own files and branch. It blocks any `Edit`, `Write` or `NotebookEdit` tool call whose target path lies in the main checkout. When a file in the main checkout does need changing, there are two routes: make the edit yourself, or start an interactive Claude Code session in the main checkout.